**Questions owners ask about Cowork and prompt injection**

These answers apply to Claude Cowork on Team and Enterprise plans, in organizations whose members see Chat and Cowork as separate options.

*Why does Cowork get its own risk discussion?*
Cowork is agentic, meaning that Claude acts on a member's behalf, and it can reach the internet. Together those traits create risks that are unique to it. Prompt injection, where content that Claude reads attempts to steer it into unintended actions, is among them.

*Hasn't Anthropic already handled this?*
In part. Model training and content classifiers are among the safety measures that Anthropic has implemented for Cowork. The remaining risk of prompt injection attacks is non-zero, so those measures are not a guarantee.

*Our network egress allowlist is strict. Is web access covered?*
Not fully. Cowork respects the organization's network egress permissions, but they don't apply to web fetch, web search, artifacts, or MCPs, including Claude in Chrome. Members should still restrict Claude's browsing and web access to trusted sources. An owner can also turn off web search in Organization settings > Capabilities and turn off Claude in Chrome in Organization settings.

*What should members do about files?*
They should avoid giving Claude access to files that contain sensitive information.

*What if a member sees Claude do something odd?*
The member should report suspicious behavior immediately. Since no safeguard removes prompt injection entirely, an unexpected action should not be dismissed on the assumption that the classifiers would have caught an attack.